`MCP_SDK_GENERATION` is a Claude Code environment variable tied to MCP compatibility mode. Setting it to `v1` keeps every MCP server on the earlier handshake. That choice has two costs: MCP tasks are unavailable, and MCP OAuth sign-in checks are weaker. Claude Code reads the value once per process, so set it before launching.

```bash
export MCP_SDK_GENERATION="v1"
claude
```